**Where to enter the package server's address**

Two sisters compare notes. One is an independent statistician on a Max plan, and the other is an Owner of her biotech startup's Team plan. Each has the address of an in-house package server and can't find where to type it.

In Claude Science, such a server is a package mirror, and where its addresses are saved depends on the plan:

- **Pro, Max, and Ultra:** in the Claude desktop app, go to **Science** in the sidebar and fill in **Package mirror** under **Your computer**. If the sidebar doesn't show **Science**, look in **Settings > Capabilities**.
- **Team and Enterprise:** an Owner goes to **Organization settings > Capabilities** and, under **Code execution**, selects **Add** next to **Organization package mirrors**.

Saving the addresses is the first step. Network access, any login, and an app restart follow.